An archived `anthropic_beta_memory_store`, the Anthropic Terraform provider's resource for a container of agent memories, supports fewer operations than an active one. It can't be attached to new sessions, its memories can't be created or updated, and the store itself can't be updated. Four operations remain: reading its memories, deleting its memories, redacting their versions, and deleting the store.